**When does Claude Tag actually attach my credential to a request?**

*I added a credential to a Bundle over the API. Does it go on everything Claude sends, or only on GETs, or what?*

A credential that you add through the Claude Tag API (beta, Claude Enterprise only) applies when Claude's request satisfies two matches together. The host has to match the credential's `allowed_hosts`, and the path has to match its `path_prefixes`. Matching only one of the two isn't enough. If you left `path_prefixes` out, every path matches.

The request must also use HTTPS on port 443, so a call over plain HTTP or to another port doesn't get the credential. The HTTP method plays no part: a matching request can use any method.